Saving a trace to a file was supposed to be easy, but the developer of a chess-tutoring bot finds only the response in it. She ran the Anthropic CLI, `ant`, with `--debug` and redirected standard output. The flag prints HTTP requests and responses to stderr, so that is the stream to capture:

```sh
ant models list --format json --debug 2> trace.txt
```

Opening the file, she sees `Authorization` masked and assumes the rest is clean enough to post in the team chat. That assumption is wrong. `ant` redacts a fixed list of request headers: `Authorization`, `X-Api-Key`, `Cookie` and a few others. Request and response bodies print in full, including prompts, uploaded files and vault secrets. So do response headers and other request headers, such as a token set through `ANTHROPIC_CUSTOM_HEADERS`. She reads the whole trace before sharing it.